**Where `input_transformations` replaces the probe**

`input_transformations` is the response array in which dropped `thinking` blocks are reported on Claude models with preserved thinking, the check that ties each block to its earlier conversation. On Amazon Bedrock and Google Cloud Vertex AI, reading this array directly is the way to observe drops. The Python script `drop_block_probe.py` is no help there: it is first-party only, authenticates against `/v1/messages`, and cannot replay captures taken on either platform. Send the requests with the account's own client and inspect the array in each response.